A head of privacy has two questions on her list. A new rule has arrived and she wants to know where the company falls short of it, and she also suspects day-to-day work has moved away from the written policy.

Claude for Legal's `privacy-legal` plugin uses a separate command for each direction of change. For an incoming rule, `/privacy-legal:reg-gap-analysis [regulation]` diffs the new regulation against current policy and practice and produces a remediation plan. For internal drift, `/privacy-legal:policy-monitor` runs a weekly sweep that crawls outputs for gaps between policy and practice and drafts updates to the policy language. It can also answer a direct query about a proposed new practice. The sweep needs an outputs folder configured during setup, while direct-query mode works without one.